The seo-ai-visibility skill in Anthropic's small-business plugin tells Claude to confirm facts with the business owner once, in a single batch, and then write. Its sample request covers the current tune-up price, an emergency response time the owner will stand behind, towns served and not served, the license number, and conflicts such as a founding year given as 2009 on the About page and 2011 in the footer. Where no answer comes back, Claude is to leave a visible gap like "PRICE TO CONFIRM" rather than guess, because a made-up price must not reach a live page.